Step 9.1, "Coverage in force", of the fictional Acme Insurance manual in the desk_agent eval (Anthropic's claude-cookbooks) tests the date of loss against policy dates. An endorsement counts only when its effective date is on or before the date of loss, a rule that holds wherever endorsements matter later in the procedure. The loss must fall on or after policy inception. For a lapsed policy, exclusion EXCL-07 removes a loss on or after the lapse date and before the reinstatement date, while a loss on or after reinstatement is covered. Coverage not in force yields the verdict DENY.